**Q: What's omnicasa-basics for? The name doesn't tell me much, and I can't work out when it applies.**

In the Omnicasa plugin for Claude, `omnicasa-basics` is the skill that sets out house rules for working in Omnicasa, a real estate CRM, with the omnicasa tools. Its intended use is broad: whenever a task reads or changes Omnicasa properties, contacts, agenda, tasks, documents or messages. Looking data up counts just as much as editing it. The plugin's two other skills target narrower jobs, with `daily-briefing` producing an agent's daily overview and `listing-texts` handling property ad texts and descriptions.